**The value `2026-10-21` in a federation issuer request**

The date `2026-10-21` appears in the example call to Get Federation Issuer, the Claude API operation `GET /v1/organizations/federation_issuers/{federation_issuer_id}` that returns one registered external OIDC identity provider. It is the value of a string header that the endpoint marks as optional, named `anthropic-version`:

```
anthropic-version: 2026-10-21
```

Unlike that header, an `org:admin`-scoped OAuth access token is required, and an Admin API key cannot take its place.